**Getting AADSTS53000 from Claude's Microsoft 365 connector, but my work laptop is definitely compliant. What am I doing wrong?**

Check the browser profile you connected with. Under a device compliance Conditional Access policy, Claude's Microsoft 365 connector relies on a device record made when you connect, and that record is created only if your browser can prove the device to Microsoft Entra. A compliant device used with a browser profile that isn't signed in to your organization is treated as not compliant.

To clear AADSTS53000, reconnect the connector from a device that meets the policy, in a browser signed in to your organization. Your most recent connection is the one that counts.